The `organization_id` query parameter of Get Plugin Marketplace (`GET /v1/organizations/plugin_marketplaces/{marketplace_id}`, Claude API, Claude Enterprise only) lets a qualifying key read a child organization, and a bad value produces one of two errors. If the value is neither an organization UUID nor an `org_`-prefixed ID, the response is a 400. If it names an organization that is not a child of the key's parent, or one where the Plugins API is not available, the response is a 404.